**Q: I'm new to the Claude Messages API. Is there a way to give Claude a one-off instruction that doesn't keep costing me tokens for the rest of the chat?**

Yes, that is what a turn-scoped system message is for. It is a message with `role: "system"` inside the `messages` array that reaches the model for a single turn. Afterward it remains in the conversation history, but it costs no tokens. You create one by setting `clear_at` to `"next_user_message"` on the system message. The feature is in beta, on the models and platforms that support mid-conversation system messages (Claude Opus 5.6, for example), and requests need the beta header `mid-conversation-system-clear-at-2026-08-21`.